**Checking that an MCP server connected**

To verify whether a Model Context Protocol (MCP) server, an external tool provider, connected during a Claude Agent SDK run, inspect the messages from `query()` and pick out the one whose subtype is `init`. Python code tests for a `SystemMessage` instance, while TypeScript code tests that `message.type` equals `"system"`. Both then read `mcp_servers`, which can still say `pending` for a server awaiting credentials. This message is the system init message.

```python
if isinstance(message, SystemMessage) and message.subtype == "init":
    print(message.data.get("mcp_servers"))
```

```typescript
if (message.type === "system" && message.subtype === "init") {
  console.log(message.mcp_servers);
}
```